An office manager keeps the director's signature in an awkward form: a web designer once sent it as a long text string with the picture embedded inside. She wants to put it on a thank-you letter in PDF form and asks whether that string will work.

It won't. In the PDF Viewer plugin from Anthropic's anthropics/knowledge-work-plugins repository, the `/pdf-viewer:sign` command uses image annotations whose `imageUrl` field says where the picture comes from. That field accepts local file paths or HTTPS URLs. It does not accept data: URIs, which is the embedded form she has.

She therefore needs the signature as an image file with a path such as `/path/to/signature.png`, or at an HTTPS address. The command's tips mention one more route: users can drag and drop the signature image directly onto the viewer.